A freelance developer, Tomás, has added Zoom's phone panel to a client's recruiting dashboard. The panel sits in its own frame, and he needs a way for the dashboard's buttons to send it instructions.

The Smart Embed postMessage bridge example in the phone skill of the partner-built Zoom plugin (anthropics/knowledge-work-plugins repository) shows the setup. The host page first finds the Zoom Phone Smart Embed iframe by its id and defines the origin that commands are addressed to:

```javascript
const ZOOM_ORIGIN = 'https://applications.zoom.us';
const iframe = document.querySelector('#zoom-embeddable-phone-iframe');
```

Every command then goes out in the same shape, where `message` is an object with a `type` and `data`:

```javascript
iframe?.contentWindow?.postMessage(message, ZOOM_ORIGIN);
```

This works because Smart Embed's event and control flow is based on `window.postMessage`. Tomás passes `ZOOM_ORIGIN` as the target origin on each command, whether he is initializing the phone or placing a call.